The `effort` parameter steers how deeply Claude thinks in adaptive thinking mode (`thinking: {"type": "adaptive"}`, where the model decides when and how much to think). It belongs inside `output_config` in a Messages API request:

```json
{"output_config": {"effort": "medium"}}
```

Five levels exist. Ordered from least thinking to most, they are `low`, `medium`, `high`, `xhigh`, and `max`. Availability of the top two, `xhigh` and `max`, depends on the model. Adaptive mode uses this parameter in place of a token budget.